**The CORS 401 and the `Origin` header**

`CORS requests are not allowed for this Organization` opens a particular 401 message from the Claude API. Although 401 usually concerns credentials, yours is not the issue here. Two conditions combine to produce it: the request has an `Origin` header, something browsers add, and your organization or workspace has a setting that refuses requests made straight from a browser. Editing the browser request cannot resolve the error. Move the call to a back end that you run.